Multi-agent teams, where a lead agent starts helper agents through a tool, apply Anthropic's elapsed-time technique to every member. The sentence "Time matters here: do not spend time that can be avoided, and the earlier a correct result is obtained, the better." closes the lead's task and also closes each helper's brief. All agents read one shared clock, shown as a marker like `[elapsed 252s]`. One detail of the measured Claude Opus 5.5 team runs on the Claude API: a helper's report reached the lead in a separate message after the clock, not within the last tool result.